Panic set in when the owner of a product-catalog tagging agent opened the morning log. The agent had run all night, yet its last Claude API response listed about 4K under `input_tokens`. She concluded that the agent had lost its history and began writing code to resend it.

Nothing was lost. With prompt caching in use, `usage.input_tokens` is not the total prompt size. It counts only the tokens processed uncached at full price, which in a healthy cached loop is just the tail after the last breakpoint (the last cache marker in the prompt). For an agent that has run for hours, a figure like 4K means that the rest was served from cache.

She should check the sum instead of the single field: `input_tokens + cache_creation_input_tokens + cache_read_input_tokens` gives the full prompt size.